Before turning a local Claude Code session into a project thread, look after any uncommitted changes if it has a worktree, because the desktop app archives the original session. When some part can't be moved, the app may leave that session open instead. Either way, the original survives if you later delete the thread or the project. The move starts from the session's menu in the desktop app, through **Move to project** when it's listed there or under **Move**. Projects are a public beta, and this option is unavailable on Enterprise.